**How a Git worktree maps to a branch and a Claude Code instance**

A Git worktree is a complete copy of a project in its own directory, and each one corresponds to a separate branch. Branch `feature_a` can live in one folder and `feature_b` in another, with both folders holding the same files, such as `main.py`, `tools/document.py` and `tools/math.py`. For parallel development, you start a separate Claude Code instance inside each worktree, and the instances then work in total isolation.